**Troubleshooting entry: three streaming symptoms in the Anthropic TypeScript SDK**

The Anthropic TypeScript SDK can deliver a Claude API response piece by piece over Server-Sent Events (SSE). It has a low-level form, `client.messages.create({ ..., stream: true })`, and a helper form, `client.messages.stream(...)`. The symptoms below come from expecting one form to act like the other.

**Symptom: the loop ended and no complete message exists.**
With `stream: true`, the call hands back an async iterable of stream events and nothing more. No final message object is assembled. Switch to the helper, which accumulates the response and accepts event handlers:

```typescript
const client = new Anthropic();

const stream = client.messages
  .stream({
    model: "claude-opus-5-6",
    max_tokens: 1024,
    messages: [{ role: "user", content: "Describe a lighthouse." }]
  })
  .on("text", (text) => console.log(text));

const message = await stream.finalMessage();
```

**Symptom: the code only forwards events, and memory matters.**
Accumulation is unnecessary here. The low-level form consumes less memory, since it skips building the final message:

```typescript
const stream = await client.messages.create({
  max_tokens: 1024,
  messages: [{ role: "user", content: "Describe a lighthouse." }],
  model: "claude-opus-5-6",
  stream: true
});
for await (const messageStreamEvent of stream) {
  console.log(messageStreamEvent.type);
}
```

**Symptom: a `stream: true` response keeps arriving after it is no longer wanted.**
Cancel it. Leaving the `for await` loop with `break` cancels the stream, and so does a call to `stream.controller.abort()`. The first fits a decision made inside the loop body, and the second fits code elsewhere that holds the `stream` object.